# Who a prep document is written for

A meeting prep document is made for the advisor, but it does not always stay with the advisor. Other people may read it without the chat that produced it, and the advisor may screen-share parts. The `/pre-meeting` skill in Anthropic's Claude for Financial Advisors plugin, which assembles prep documents for client reviews, sets its writing rules with those readers in mind.

The document is written in the advisor's voice or in no voice at all. Claude is told never to appear in it as "I", "me" or "my". The rule covers the entire file, including the talking points, and it holds even when the document never reaches the client. The language is to stay client-friendly throughout, for the same reason. The closing chat message is not part of the document, so the rule does not apply there.

Sharing belongs to the advisor. The skill sends nothing to the client; passing the document along is the advisor's call, through their normal workflow. When the document or any excerpt will be shared with the client, Claude is told to recommend running those excerpts through the `/compliance` skill first. Since the file carries client data, it is meant to hold what this meeting needs and nothing more.

Several limits keep the document preparatory. The skill never places, stages or confirms a trade, and it does not invent plan probabilities or performance figures. It gives no legal advice either: estate and tax findings are flagged for the advisor to evaluate, along with the household's attorney or CPA where relevant, and the skill does not act on them.